**Comparing curl commands for archiving a Managed Agents thread, I noticed `Content-Length: 0` in some and not in others. Which ones have it?**

Two of the three have it. The Archive Session Thread call (Managed Agents beta) is a POST that the examples send without a body. The example for the Claude API at `api.anthropic.com` and the one for Google Cloud (Anthropic managed) at `claude.googleapis.com` both include:

```bash
-H 'Content-Length: 0'
```

The example for Claude Platform on AWS leaves that header out. If you are porting a script from one platform to another, match the example for the platform you are calling: include the header for the Claude API and Google Cloud, and omit it on AWS.